**Q: I put Claude in Chrome on Skip so it would never interrupt me, yet it still stopped to ask about one of my connector tools. Bug?**

That is intended behavior if the tool is set to "Always ask." In "Skip all approvals" (Skip) mode, Claude normally doesn't pause and nothing checks its actions automatically, but a connector tool marked "Always ask" is the exception. Claude is built to ask before each use of that tool, even in Skip.

This matters for scheduled tasks too: a scheduled task may finish without that tool. If a scheduled task depends on a particular connector tool, check whether you've set it to "Always ask." Keep in mind that Skip is meant only for tasks where you completely trust every action, connector, file, and app involved.